Nobody at the bicycle manufacturer remembers adding half the outside tools that appear in its Claude Enterprise organization. A developer is asked for a simple table: tool, on or off, added by whom.

The Admin API's Connectors API returns that information. A Compliance Access Key with `read:compliance_org_data` can read it while the Compliance API is on:

```http
GET /v1/organizations/connectors
anthropic-beta: ce-connectors-2026-09-16
```

Every connector in the result shows whether it's on, which tools it restricts, and who added it. Connectors that Anthropic added appear too. For a single one, call `GET /v1/organizations/connectors/{connector_id}`, filling in the connector's `id`.

The Connectors API is in beta for Claude Enterprise organizations and unavailable where HIPAA readiness is enabled. Omitting the `anthropic-beta` header yields 404 Not Found.